How much payload code you touch in a migration to Claude Platform on AWS depends on the API you call now. InvokeModel or Converse calls on Amazon Bedrock `bedrock-runtime` need their requests and responses reshaped into Messages API format, on top of the other updates. Those other updates are adding the `anthropic-workspace-id` header and changing the model IDs, SigV4 service name, and base URL. The integration whose request bodies already fit is Claude in Amazon Bedrock, `bedrock-mantle`.